**A 400 with no error code caused by a bad profile ID**

When a Claude API request in Claude Platform linked billing (beta) fails with 400 `invalid_request_error` and carries no error code, one possible cause is the ID that identifies the customer. A malformed ID triggers it, and so does an ID that matches none of your organization's user profiles. Look up the customer's actual user profile ID and resend the request with that value in the `anthropic-user-profile-id` header.